Security posture events are activities in the Activity Feed of Anthropic's Compliance API. They report changes to attestations, the values that an organization records for its security controls on the Security posture page. An organization can ingest these activities into a security information and event management (SIEM) system. Access depends on the credential: it must be a Compliance Access Key that covers the organization, and that key must hold either the `read:compliance_activities` scope or the `read:org_audit` scope.